The on-call developer at a bike-share operator gets paged whenever the plugin inventory sync fails, and half the time it works again before he opens his laptop. The logged status is `503`.

From the Plugins API, available to Claude Enterprise organizations, a `503` is usually a temporary failure. The sync should retry with backoff, waiting longer after each attempt, and give up at a retry limit that the team chooses. It should do so only for requests that are safe to repeat. His inventory reads are safe. An upload is not, since it might have been stored already.

In this Python sketch, `send_read` is his own function, and five attempts is his own choice:

```python
import time

for attempt in range(5):
    response = send_read("/v1/organizations/plugins")
    if response.status_code != 503:
        break
    time.sleep(2 ** attempt)
```

The pager then fires only after the last attempt fails.